**Building a config validator for our Claude API client. Is a table of model to allowed effort levels enough?**

It needs a second key: the `thinking` setting. Some `thinking` settings reject the top effort levels, and the Claude API answers that combination with a 400 error. A level can therefore appear in a model's list of supported efforts and still fail in your code because of the `thinking` configuration sent alongside it.

Have the validator check the pair. For each model, read its thinking and effort rules together, and allow only the `output_config.effort` values that the model accepts with the `thinking` setting your requests actually carry. Apply the same filter when choosing which levels to include in an effort sweep.